A reseller of workplace software is building one control panel for all its Claude customers. The product manager lists features: spending caps, plugins, tags on projects, Claude Tag and training sign-ups. The developer must decide which customers see which.

Every item on that list maps to Admin API endpoints that only Claude Enterprise (claude.ai) organizations can call. For customers with a Claude Console (Claude Platform) organization, the panel should hide them all.

| Endpoints | Claude Enterprise status |
| --- | --- |
| Spend limits | Available |
| Plugins | Available |
| Project tags | Available, in beta |
| Claude Tag | Available, in beta |
| Claude Academy enrollments | Available, except with HIPAA readiness enabled |

The last row needs a second check beyond organization type. An Enterprise customer that has HIPAA readiness enabled cannot use the Claude Academy enrollment endpoints, so the panel should leave out training sign-ups for that customer too.